**Q: My manager wants to know how many Claude Code sessions our self-hosted runners have started, and whether people launch them from web, mobile or desktop. Is that tracked?**

It is, in the Prometheus counter `claude_code_self_hosted_runner_sessions_started_total{client_platform}`. It counts the session child processes a runner has spawned over its lifetime, with one series for each session origin. Origins include `web_claude_ai`, `ios`, `android`, `desktop_app`, and `claude_code_cli`. When the server didn't send an origin, the label is `unknown`.

Because the count is split by origin, add the series together for the fleet total:

```promql
sum(claude_code_self_hosted_runner_sessions_started_total)
```

Self-hosted environments, where these runners execute Claude Code cloud sessions on your hosts, are in public beta on Team and Enterprise plans.